**Timeline: Shortcut's spreadsheet benchmark and its use of Claude**

Shortcut is the AI spreadsheet tool made by Fundamental Research Labs. The lab measures AI models on its own benchmark, a set of realistic and difficult Excel problems with verifiably correct answers, scored out of 10. The milestones below come from Anthropic's case study.

**First launch.** The strongest models that the lab tested scored in the 4-to-5.5 range. Co-founder Nico Christie, who leads Shortcut, reported a task failure rate of roughly 70% with other model providers.

**Model selection.** After multiple providers were run through the benchmark pipeline, Claude became the only model in production for Shortcut. A key factor was adaptation effort. Other models took rounds of prompt engineering and benchmarking to work around model-specific behavior, while swapping in Opus took none. "There's very little Claude-specific prompting we have to do," Christie said.

**January 2026.** Almost half a trillion tokens passed through the Shortcut platform during the month.

**February: Claude Opus 4.6.** Anthropic released Opus 4.6, the team swapped it in with no prompt changes, and the benchmark score climbed from 7.29 to 8.08. Christie called it "a step change in improvement" and added: "Hard tasks that were impossible became doable. Medium tasks became easy. Easy tasks were just completely saturated. It was a total change, in the same way it was for coding."

**As of the case study.** Each Claude model upgrade had delivered measurable gains for Shortcut without requiring engineering work. For Christie, that pattern shapes how the team thinks about its roadmap, since what Shortcut can offer users improves as Claude's capabilities do.